**Q: My SKILL.md was getting long, so I moved half of it into a second markdown file. That keeps me within the 5,000-token guideline, right?**

Not according to the Claude Cookbook notebook "Building Custom Skills for Claude" (published October 15, 2025). Claude skills load by progressive disclosure in three stages: metadata, instructions, then resources. That notebook defines the instructions stage as covering all of the skill's `.md` files, and it recommends under 5,000 tokens for the stage.

By that description, text moved from `SKILL.md` to something like `EXAMPLES.md` still belongs to the instructions stage, which loads when the skill is relevant. Multiple markdown files help you organize a custom skill, but measure them together against the recommendation. Scripts and other files belong to the third stage and load as needed during execution.